**A mostly cached prompt can still cross the pricing line**

Suppose a Messages API request reads 95,000 tokens from the prompt cache and writes 10,000 new ones. Cached reads and writes both count, so the prompt is over 100,000 tokens. On Claude Haiku 5.5 that makes the whole request, output as well as input, cost 5 times as much. The preventive step under this long context pricing is compaction, done between tasks before the prompt gets that large.